**Checking a Claude Code plugin's contents and token cost**

How many tokens a plugin is projected to cost per session, and which components it contains, can be checked from the command line since Claude Code 2.1.139. The command that prints both is `claude plugin details <name>`.

A "not found" result during installation also comes later in the process from that release on. Before giving that report, Claude Code refreshes the marketplace automatically and tries again. This applies to the marketplace form of the install command:

```bash
claude plugin install <name>@<marketplace>
```